An equity research associate types a slash command to benchmark a stock against its peers, presses enter, and realizes she forgot to name the stock. With the `/comps` command in the financial-analysis plugin of Anthropic's anthropics/financial-services repository, that omission is covered. When no company name or ticker is provided, the command tells Claude to ask, "What company would you like to analyze?"

That question belongs to the first of four workflow steps. Step 1 gathers company information. Step 2 loads the skill that builds the comparable company analysis:

```
skill: "comps-analysis"
```

Step 3 creates the Excel output, and Step 4 delivers the output to the user. Had she included a name or ticker, Step 1 would simply have used it.